**I assumed I could pass `office_agent` as a product when pulling artifact stats, since it's one of the Cost & Usage product names. Which values does the artifacts endpoint use?**

`office_agent` is not among them. On the Claude API's Get Artifact Activity endpoint, `GET /v1/organizations/analytics/artifacts`, the `product` dimension is limited to the four surfaces that create artifacts: `chat`, `claude_code`, `cowork` and `chat_cowork_unified`. The last value stands for Chat and Cowork unified, and it has a condition: `filter[]=product:chat_cowork_unified` is accepted only where Chat and Cowork unified is available. When you group by `product`, the response rows contain only these four values as well.